Progress updates and thinking titles on the Claude API each depend on a beta. Titles use the `display` value `"titles"` in `thinking` together with `thinking-display-titles-2026-12-01`, and updates use `"updates"` together with `thinking-display-updates-2026-08-18`. A request that sends `"updates"` without its beta, or any unrecognized value, gets a 400 `invalid_request_error`. Supplying the beta or switching to `"summarized"` or `"omitted"` clears the error, which reads:

```text
thinking.{type}.display: Input should be 'summarized', 'omitted'
```